# Comparison: The Three Seed Documents in privacy-legal Setup

Part 4 of the cold-start interview in the privacy-legal plugin (Anthropic's claude-for-legal GitHub repository) is titled "Seed documents" and is allotted 3-4 minutes. It asks for three documents because they show how a privacy team actually works. The cold-start-interview skill gives Claude a different reading instruction for each one.

| Document | Which version | Reading instruction |
|---|---|---|
| Privacy policy | The current, public one | Extract every commitment |
| Data processing agreement (DPA) template | The standard one pushed on customers or vendors | Map every term to the interview answers |
| Privacy impact assessment (PIA) | One the user is happy with | Extract the structure as a template |

**The policy is read for promises.** Claude is to record the data categories collected, the purposes, retention, third parties and user rights. The PIA skill later checks against these commitments, and every PIA and DPA has to be consistent with them.

**The DPA template is read for differences.** It is the team's stated playbook, so Claude is to compare it term by term with what the user said in the interview and raise any deltas. The skill's own illustration reads: "you said 72-hour breach notification but your template says 'without undue delay' — which is the real position?"

**The PIA is read for form.** What Claude is to take from it is the section headings, the depth of analysis and the format of risk statements. That extracted structure becomes the default output format of the pia-generation skill.